# Troubleshooting: Claude Tag rejects a host in a new Bundle credential

**Symptom.** A call to the beta endpoint `POST /v1/organizations/claude_tag/bundles/{bundle_id}/credentials` fails, and the `allowed_hosts` list is the suspect. That list names the hosts to which Claude Tag sends the credential, the secret that a Bundle holds for an outside service.

**First step.** Read `error.details.error_code` in the response body. The endpoint's own error codes are reported in that field. The HTTP status alone is not enough, because two of the three host errors share status 400, and the endpoint can also answer with the Claude API's general HTTP errors.

**`credential_host_not_allowed` (400).** One of the hosts in the request is a host that no credential may reach. Remove it from the request.

**`credential_host_restricted` (400).** The cause is the organization's own configuration. It has a network rule that covers a host in the request, and the rule either blocks requests to that host or requires approval for them. Both kinds of rule produce this code, so a host that only needs approval is refused as well.

**`credential_host_in_use` (409).** The conflict is inside the Bundle. It already holds a read-only credential that covers a host which the new `allowed_hosts` covers too. A read-only credential has `read_only` set to true: the API cannot update or delete it, and a person changes it in claude.ai.

**Check wildcards.** An entry can be a hostname or `*.` followed by a domain, which covers the hosts under that domain and not the domain itself. `*.example.com` therefore covers `api.example.com`, and it collides with a read-only credential for that host even though the two entries are spelled differently.